**One-pass schema conforming in Anthropic Ruby SDK 2.21.0**

One-pass conforming was a performance improvement to the helpers in Anthropic Ruby SDK 2.21.0 (2026-12-14). The SDK began conforming a model class's output schema once, for classes given as `output_config[:format]` or as the deprecated `output_format`. As a result, a schema that a second pass used to change again was sent after the first pass. That difference takes one of two things: a structural keyword written by hand, such as `all_of:` or `type:` in a field's options, or a field type of your own.